**I had Claude build me a little water-tracking widget for my iPhone. Is it stuck on the Home Screen, or is there some quicker way to log a glass?**

It can go further than the Home Screen. A December 21 update to the Claude changelog entry on Home Screen widgets announced that, on iPhone and iPad, you could add a Claude-made widget to your Lock Screen. The same update said you could run the widget's main action, with logging a glass of water as its example, from three places: Control Center, a Lock Screen button, or the Action button. The widgets are in beta on Pro, Max, and Ultra plans and need iOS 26.4 and later on iPhone and iPad.